**Claude Code Base Action: development scripts**

Claude Code Base Action, a GitHub Action for running Claude Code in GitHub Actions workflows, gives contributors four development scripts, all run through the Bun runtime:

- `bun test` runs all tests.
- `bun run typecheck` type checks the code.
- `bun run format` formats code with Prettier.
- `bun run format:check` checks code formatting.

The list comes from the project's contributing guide, `base-action/CONTRIBUTING.md` in the anthropics/claude-code-action repository.